# How a session's classification sets its endpoint and its request budget

Anthropic's Compliance API returns session transcripts for Claude Enterprise organizations through two endpoint families. The family determines where a transcript is retrieved and which rate limits the retrieval consumes.

*Local sessions* take place on a user's own machine. Their transcripts are captured while the user is signed in with a Claude Enterprise account. The apps in this family are Claude Code, Cowork, Claude in Chrome, Claude Science, Claude for Microsoft 365, and the Claude add-ins for Google Docs, Google Sheets, and Google Slides.

*Remote sessions* run in the cloud, inside environments that Anthropic manages. A Cowork session begun on claude.ai web or mobile is remote, and so is a Claude Tag session begun in Slack. Cowork therefore appears in both families.

Two details keep "remote" from meaning simply "hosted by Anthropic." Claude Tag sessions may also execute on a self-hosted runner pool. Sessions in the new projects experience are classed as remote no matter where they run, so their transcripts always come from the remote session endpoints.

The rate limits follow the same split. All `/v1/compliance/*` endpoints draw on one allowance of 600 requests per minute for each parent organization, the top-level container of an Enterprise tenant. (A standalone Claude Console organization, which has no parent, gets that allowance for itself.)

| Endpoint family | Shared 600 per minute | Second budget |
| --- | --- | --- |
| Local session endpoints | Applies | None |
| Remote session endpoints | Applies | Applies as well |

A job that fetches Claude Code transcripts from users' machines has one limit to track. A job that fetches Claude Tag or new projects transcripts must stay within two.